**My product manager wants a push notification whenever Anthropic bans one of our Claude API user profiles. Can I promise that?**

Don't promise it, because delivery of these events isn't live. Organization webhooks (beta on the Claude API, header `webhooks-2026-10-07`) define two event types about enforcement actions, which are restrictions or bans on a user profile:

- `user_profile.enforcement_action_opened`: Anthropic restricts or bans a profile.
- `user_profile.enforcement_action_resolved`: that action ends.

You are allowed to register an endpoint for both and to build a handler from the published event format. Nothing will reach it, though, since Anthropic doesn't send either event. To see a ban, read the profile itself: its `enforcement_status` is `banned` while a ban is open.